A privacy officer at a pharmacy chain is closing out an incident in which a prescription record was posted in Slack. Every cleanup option in the admin pages has been used, yet he suspects Claude came across the message while searching on behalf of a different channel.

Claude Tag, the Claude app that works in Slack channels, can retain data that the admin controls for removing a channel's scope and deleting memory notes don't delete. That includes the workspace's stored memory and any transcript in another channel whose session found the message through search.

To have this protected health information (PHI) deleted, the organization emails privacy@anthropic.com and requests deletion of the retained data. The email should include three details: the workspace, the channel, and the time of the message.